On his first day at a logistics startup, a junior engineer named Tomás is asked to register a new Zoom integration so the team can begin work. He has a Zoom login but has never opened the developer side of the site.

The Marketplace reference in the Zoom plugin, a partner-built Claude plugin in Anthropic's knowledge-work-plugins repository, lays out the opening sequence in five steps:

1. Go to marketplace.zoom.us, the Zoom App Marketplace.
2. Sign in with a Zoom account.
3. Click **Develop** → **Build App**.
4. Choose an app type.
5. Configure the app settings.

Tomás starts here because the Marketplace is where Zoom apps are created, configured and published. Choosing a type comes before configuring settings, so he picks the type first and then fills in the app's configuration.